# Worked example: signing in from an iPhone with Claude's cloud browser

Dana has a Pro plan, and the cloud browser beta has reached her account. (The beta is rolling out gradually on Pro, Max, and Ultra plans and isn't available on Free, Team, or Enterprise.) The cloud browser runs on Anthropic's servers, and Dana can take control of it and later hand it back to Claude. In her chat, it has a store's sign-in page open.

**Opening the browser.** Dana taps the cloud browser's card in the chat. Tapping "Open" would also work, and Android offers the same two choices.

**Taking over.** She selects "Take control" and enters her email address and password. Claude can see what she enters during this step. Anthropic tries to hide passwords, but this depends on how the store's site is built, so Dana doesn't count on it.

**The one-time code.** The store asks for a one-time code. It can be hidden from Claude only if the store marks that field as a one-time code field.

**An interruption.** Dana only wanted to check something in her account herself and didn't want Claude acting as her. She puts the phone down, and the time limit returns control to Claude while she is still signed in. Claude is now signed in to the store in that chat.

**The correction.** She selects "Take control" again and signs out of the store. Had she signed in with an account such as Google or Apple, she would sign out of that too. She then taps "Hand back," the iPhone and Android label for "Hand back to Claude."